# Refresh calendar for provider, exclusion and utilization tables

The detectors (D1, D2 and so on) in the fraud-detection skill of the anthropics/healthcare plugin read public tables that are refreshed at different rates. The calendar below orders the provider-status, exclusion, enrollment and utilization tables from most to least frequent. All but one come from the data.cms.gov DCAT catalog under the fetch kind `cms-catalog`.

**Weekly**
- `order_and_referring` lists providers eligible to order or refer and serves D9.

**Monthly**
- `leie` holds OIG exclusions for D3 and D10. It is the exception to the catalog rule: a CSV at the stable URL `oig.hhs.gov/exclusions/downloadables/UPDATED.csv`.
- `revoked_providers` covers revoked Medicare suppliers, also for D10.
- The `owners_*` tables record ownership of HHA, hospice, SNF and hospital facilities for D18.
- `ffs_enrollment` and `taxonomy_crosswalk` give D7 its PECOS enrollment data and specialty map.

**Quarterly**
- `opt_out` contains the opt-out affidavits that D14 reads.

**Semiannual**
- `market_saturation_county` compares provider density with beneficiaries for D17.

**Annual**
- `partb_by_provider*`, `psps` and `partb_by_geography` are the Part B utilization benchmarks behind D7.
- `dmepos_by_supplier` and `dmepos_by_referrer` describe DMEPOS utilization for D15.
- `partd_by_provider` reports Part D prescribing for D16.

Among these tables, D7 draws on two schedules at once, since its benchmarks are annual while its enrollment and specialty tables are monthly. Both D10 inputs refresh monthly, but by different routes: `leie` from the OIG address and `revoked_providers` from the CMS catalog.